A connection to `api.pagespool.com` is made by a component called "Pagespool for pastel". That component is one half of a two-part package in the Claude marketplace, and the other half is called `color-palette-generator`. Together the pair make up the listed contents of Color Palette Generator, Pagespool's Claude plugin for building palettes of up to eight colors.